**Working with the memories inside a Bedrock memory store from Go**

A Go program that needs to add, read, change, enumerate or remove the memories in a Bedrock memory store uses a service nested one level below the store itself. In anthropic-sdk-go, Anthropic's Go SDK, the stores are handled by `client.Beta.Bedrock.MemoryStores`, and the memories within them by `client.Beta.Bedrock.MemoryStores.Memories`. That nested service belongs to the beta part of the client, and its five operations are named `New`, `Get`, `Update`, `List` and `Delete`.

```go
memories := client.Beta.Bedrock.MemoryStores.Memories
// memories.New, memories.Get, memories.Update, memories.List, memories.Delete
```